**So Anthropic's legal team doesn't see Claude as a replacement for lawyers. Is that fair to say?**

Yes, going by Mark Pike, Anthropic's Associate General Counsel. In Anthropic's December 8, 2025 article on how its legal team uses Claude, he said: "We're not replacing lawyers. We're pushing out the frontier of what's possible. We're empowering them with the skills and tools they need to get their best work done." The workflows described in that article are consistent with his statement: they route work to lawyers for approval, not around them. About the team's Claude-based marketing review tool, Pike noted, "I still read the blog post. I'm still reviewing the work."